**Q: We use Claude Opus 5 in Claude Desktop on a third-party deployment. Where do I set the effort, and how do I turn extended thinking off?**

Effort is set in the model picker. Claude Desktop v1.24012.9, released on 2026-07-24, added the five-level effort selector for Claude Opus 5 on third-party (3P) deployments, so you can choose among five levels there. Turning extended thinking off isn't an option for this model: that release stated that extended thinking is always on for Opus 5. The control you have in the picker for Claude Opus 5 is the effort level.